**I've been looking at the Layerz: Financial Models plugin for Claude and I assumed it was just one general-purpose skill running locally. Is that right?**

No, it comes with five skills, and they sit on top of a hosted server. The Layerz: Financial Models plugin in the Claude marketplace provides these skills: first session, business plan, monthly close, scenarios and cash, and review and fix. All five run on top of the hosted Layerz MCP server (MCP stands for Model Context Protocol). The plugin as a whole is for having an agent build budgets, forecasts, business plans and cash flow plans and keep them as live financial models.